Whenever an architect uploads a new floor plan description, a construction-estimating app written in Ruby needs to kick off fresh work with an assistant that was configured weeks ago. In Claude Managed Agents, that run is a session, and it is started from two things that already exist: an agent (which holds the model, prompt and tools) and an environment.

```ruby
session = client.beta.sessions.create(
  agent: {type: "agent", id: agent.id, version: agent.version},
  environment_id: environment.id,
  async_tools: {type: "enabled"},
  title: "Estimate for Harbor Street"
)
puts "Session ID: #{session.id}"
```

The `agent` argument here is the typed hash form, naming both the ID and the version; the shorter `agent: agent.id` is also accepted. `environment_id` points to the environment made earlier with `client.beta.environments.create`. The new session's identifier is `session.id`, which later calls use to send messages and stream events. The upload handler reuses the stored agent ID instead of creating another agent.